**Q: My assumption was that Claude Tag behaves one fixed way and my team just has to live with it. Can we adjust how it does the work?**

You can. In Claude Tag, memory and instructions are means of refining the work Claude does. Claude Academy teaches this in its "Introduction to Claude Tag" course, in a lesson called "Refine Claude's work through memory and instructions". The lesson comes first in the part named "Shape how Claude works in your channels", so it is one of several ways to tailor Claude to a team. The other two lessons in that part deal with proactivity, which lets Claude reply without a tag, and with scheduling recurring work. If Claude's results in a channel don't match what your team wants, start with the memory and instructions lesson.